Kwame coordinates a team of field technicians. His old shared spreadsheet kept breaking because the people who only needed to mark jobs as done could also delete columns and rearrange the layout. Now that Claude has built him a tracker, he wants technicians to fill it in while its structure stays as he designed it.

The contributor role fits. The tracker is an artifact, a piece of work Claude creates from a chat, and a contributor on a shared artifact like this can enter information or check off tasks but cannot make changes to the tracker itself.

Kwame adds each technician and then makes them a contributor. That second step is needed because anyone added starts as a commenter by default. His Claude plan determines what he can make and share.